**Finding the project-level bucket for each region**

A request to Claude on Google Cloud's Agent Platform comes under the project's customer-owned storage control if it names no user profile, or if the named profile lacks its own bucket for that project. Buckets in this control are your Cloud Storage buckets, assigned per region. With one or more regions holding a bucket the control's type reads `enabled`; switched off and without buckets, it reads `disabled`. The Claude API's beta Get Google-Managed Project Data Controls endpoint returns this control in the `storage` field.